**Q: My Claude Enterprise cost report has rows with `null` in them. Is data missing?**

Nothing is missing. In the Usage and Cost Analytics API's beta reports by claude.ai project and project tag, `null` means that the usage had no project or no tag value. Grouping by both produces a row for every project and value pair with usage or cost. A month grouped by project and the `cost_code` tag might look like this, with names standing in for project IDs:

- Market analysis, `CC-4410`: $864
- `null`, `null`: $500
- Contract review, `CC-4410`: $300
- Office move, `null`: $150

Group by `cost_code` alone and you get one row per value. Here `CC-4410` totals $1,164 USD, and all untagged usage merges into a `null` row of $650 USD.